# Exercise set: exempting Anthropic from a resource control policy

Customer-owned storage in Enterprise Frontier Safeguards (EFS, in beta) lets Anthropic reach your Amazon S3 bucket through IAM roles that it assumes. A resource control policy (RCP) that denies AWS STS actions to principals outside your AWS organization needs an exception first. This statement already has one:

```json
{
  "Sid": "EnforceOrgIdentities",
  "Effect": "Deny",
  "Principal": "*",
  "Action": ["sts:*", "s3:*", "kms:*"],
  "Resource": "*",
  "Condition": {
    "StringNotEqualsIfExists": {
      "aws:PrincipalOrgID": "o-exampleorgid",
      "aws:PrincipalAccount": "804820989669"
    },
    "BoolIfExists": { "aws:PrincipalIsAWSService": "false" }
  }
}
```

**Problems**

1. Which line was added, and whom does it exempt?
2. Your real statement already lists partner accounts under `aws:PrincipalAccount`. How do you edit it?
3. A Claude Platform workspace also uses a customer-managed encryption key in AWS KMS. Is the statement complete?
4. Nobody at your company wrote an RCP, and the account came from **Sign up for AWS (new)**. Can you skip the exception?

**Answers**

1. The `aws:PrincipalAccount` line, placed beside the organization ID. It exempts every principal in Anthropic's account `804820989669`, across all actions and resources that the statement covers. That account assumes the roles through which Anthropic works in Amazon S3 and AWS KMS.
2. Put `804820989669` into the existing list. Don't write a second `aws:PrincipalAccount` line.
3. No. Anthropic calls that key from a different account, `915198916910`. The statement denies `kms:*`, so that account has to be added too.
4. No. AWS manages the policies of that account's organization, and they include the statement `DenyAnyoneOutsideMyOrgAndAWS` in `ManagedAccountResourceControlPolicy`, which blocks Anthropic from assuming the roles. Read AWS's page "Managed policies for your organization" before attempting a change.